The backend of a bike-share rebalancing planner is a set of Go services. An engineer needs one more: a loop that fetches pending agent jobs, starts a container for each and quits when none remain.

For Claude Managed Agents (beta) on a self-hosted environment, the Go SDK provides a work poller that yields work items from Anthropic's queue. It is configured through `environments.WorkPollerOptions`:

```go
poller := environments.NewWorkPoller(ctx, client, environments.WorkPollerOptions{
    EnvironmentID:      environmentID,
    EnvironmentKey:     environmentKey,
    BlockMs:            param.Null[int64](),
    ReclaimOlderThanMs: param.NewOpt[int64](2000),
    Drain:              true,
    AutoStop:           param.NewOpt(false),
})
```

`BlockMs` is 1 to 999, or null for non-blocking. `ReclaimOlderThanMs` re-claims items leased to a dead worker, and `Drain` ends polling on an empty queue. `AutoStop` is false because the launched container owns the stop call. The engineer consumes the poller with `poller.Next()`, `poller.Current()` and `poller.Err()`, skipping items whose data type is not `"session"`.